**Should hillclimb rounds be small prompt tweaks?**

*I've always believed careful prompt work means rewording one line at a time. Should I spend my eval rounds on my Claude app that way?*

The example approach for `/claude-api hillclimb` goes the other way. It keeps one change per round, but spends rounds only on changes large enough to show above the eval's noise floor, the score variation that a real effect has to exceed. A rewritten section or a new rule qualifies, while a reworded line does not.

Early rounds in that approach also move between different levers, such as tool descriptions, the system prompt and `effort`, to find out where the headroom is.